An engineer building an invoice-extraction tool on Claude wrote a dozen tricky cases of his own and kept them away from the tuning process. He ran them from a terminal, noted a good score and quoted it to his team. The only trace of the raw results is a run log.

The `/claude-api hillclimb` workflow, which improves a Claude app round by round against a fixed eval, has a rule for this. Any number that gets reported must land in the recorded `vN/` directory layout, never only in a run log. Here `vN/` is the directory for round N, holding files such as `results.jsonl` for per-case results and `summary.json` for the aggregate. The rule explicitly covers privately authored held-out cases and their raw results. His twelve invoice cases and their outputs belong in that layout if he intends to quote their score.